Form mode elicitation schemas in the Model Context Protocol (MCP), which describe the structured data a server requests from a user, are limited to flat objects under the 2026-07-28 specification. Each property must be a string, number, boolean or enum, and multi-select enums are the only array properties allowed. Complex nested structures, other arrays and other advanced JSON Schema features are intentionally unsupported, which simplifies the client user experience.

```json
"requestedSchema": {
  "type": "object",
  "properties": {
    "name": { "type": "string" },
    "age": { "type": "number" }
  }
}
```